Lena runs infrastructure for a small game studio. Her build system already has an identity from an external OIDC issuer, and she wants to know what on Anthropic's side turns that identity into a usable token.

That job belongs to a federation rule, part of workload identity federation and represented in the Claude API as a `FederationRule` object. It is an authorization rule that binds an external OIDC identity to Anthropic. The rule evaluates its match conditions and mints an OAuth access token for the resolved target, such as a service account. The token is scoped to a single workspace where the rule is enabled.

To see the `match` and `target` of an existing rule, Lena calls `GET /v1/organizations/federation_rules/{federation_rule_id}` with the rule's `fdrl_` ID. That call requires an `org:admin` OAuth access token and does not accept Admin API keys.